**Workload identity federation in the Claude Code GitHub Action**

Workload identity federation is an authentication method that lets the Claude Code GitHub Action run with no long-lived secret stored. The action exchanges the workflow's GitHub OpenID Connect (OIDC) token for Claude API access through a Claude Console service account. The exchange requires this workflow permission:

```yaml
id-token: write
```

Passing your own `github_token` does not remove the requirement, and the permission must still be granted.